A freelance developer is starting a small integration for a client's Zoom Contact Center and wants one place to see which permission goes with which API call before writing any code. The Zoom plugin for Claude, kept at `partner-built/zoom-plugin` in the `anthropics/knowledge-work-plugins` GitHub repository, has such a list. Its OAuth skill includes a reference file, `skills/oauth/references/classic-scopes.md`, titled "Classic OAuth Scopes". An OAuth scope is a named permission that an app requests.

The file gives each of Zoom's classic scopes a heading, a short description and a list of associated APIs. The Contact Center entries start with `contact_center_`, for example `contact_center_role:read:admin`. The file cites https://developers.zoom.us/docs/integrations/oauth-scopes/ as its origin. The developer finds the API by name in the file, such as List roles, and reads the scope heading above it.